**Just checking: in a Tres Finance upsertRule input, filters I don't use should be empty arrays and accounts I don't use should be null, correct?**

Yes, that is what the tres-erp-rule-suggestions skill in the TRES Finance plugin specifies. `upsertRule` is the call the skill uses to apply an ERP accounting rule, and its input has an `accounts` object and a `filters` object. Unused filter fields should be empty arrays, and unused account fields should be null. For an inventory-only rule, part of the input reads:

```json
"accounts": {
  "inventory": {"name": "Digital Assets", "value": "uuid", "type": "asset"},
  "income": null,
  "expense": null,
  "fee": null,
  "gain": null,
  "loss": null,
  "unrealizedGainLoss": null
}
```

Under `filters`, entries the rule does not need appear as, for example, `"wallets": []` and `"tags": []`.